**A spreadsheet of who uploaded what**

A landscaping company keeps a shared sheet where people and scripts log their uploads of a planting-plan plugin. When an upload fails midway, no row gets written, and nobody knows whether the newest entry came from the script.

The Plugins API on Claude Platform records the author itself. Every ownership check starts with `created_by` on the plugin or version: it is yours if `created_by` is an `api_actor` with your key's `api_key_id`. To learn that ID, read it on an earlier upload made with the same key, and keep it in the script's configuration.

The field identifies a key, so it cannot separate several runs that share one. In that case, or if you do not know the ID, also compare the version's `release_notes` with what you uploaded.